# Pre-migration checklist: from the Claude API to Claude Platform on AWS

Claude Platform on AWS is operated by Anthropic, yet a few features of the first-party Claude API do not carry over or have not been verified there. Work through these items before switching traffic.

1. **Remove any dependence on fast mode.** Claude Platform on AWS does not offer it, and neither does Amazon Bedrock. Fast mode exists on the Claude API, Google Cloud Vertex AI and Microsoft Foundry, for certain models only.
2. **Replace server-side `fallbacks` with the SDK middleware.** The `fallbacks` feature is a beta on the Claude API. Its status on Claude Platform on AWS is unconfirmed, meaning not verified either way, so the middleware is the approach to use there. Bedrock, Vertex AI and Foundry do not support server-side `fallbacks` at all.
3. **Test cache diagnostics.** On the Claude API they are generally available: a request opts in with the `diagnostics` object and sends no beta header. Support on Claude Platform on AWS is unconfirmed, so run a test before monitoring code depends on them.
4. **Check the model behind per-message `effort`.** This beta (`mid-conversation-output-config-2026-07-01`) sets effort through `output_config` on a system message. Claude Platform on AWS excludes the Mythos models from it, so an application that uses it with Claude Mythos 5.1 or Claude Mythos 5.2 needs another model or has to drop the feature.
5. **Keep the task budgets header.** Task budgets are in beta on Claude Platform on AWS just as on the Claude API, and they still require `task-budgets-2026-03-13`. Vertex AI and Foundry also have the beta. Amazon Bedrock is the one platform of the five without task budgets, which matters if the team is weighing the two AWS options.